**Q: Python. How do I detect that a Claude Opus 5.6 reply ran out of context window?**

Read `stop_reason` on the response. When a Claude Opus 5.6 response fills the context window, the value is `model_context_window_exceeded`:

```python
response = client.messages.create(...)

if response.stop_reason == "model_context_window_exceeded":
    # Handle context window limit appropriately
    pass
```

Code migrating from Claude Opus 4.1 may have no branch for this case. That model, without the `model-context-window-exceeded-2025-08-26` beta header, returns a 400 error when input plus `max_tokens` exceeds the window. Claude Opus 5.6 accepts the request whenever the input fits, so the limit shows up as this stop reason and your code should handle it.